An auditor of developer tooling at an organization under HIPAA asks a pointed question: if a shell command is denied, could a plugin type it into Claude Desktop's terminal instead?

Claude Code's `hipaa-default` mod covers that route. A call of `run_in_terminal` on Claude Desktop's own `terminal` server, whether from a mod, a hook or a watch, is read as the `Bash` line it types, from the folder given in `cwd`. The line is checked against the denies that a mod's own `Bash` call meets at that start. No allow counts, not even the sandbox's. Where a deny covers the line, the call is refused, with the same limits a rule has in `Bash`.

A related tool, `open_terminal_tab`, is refused when there is a deny on the whole of `Bash`.